A moving company's quote estimator is written in TypeScript, and its analyst prototypes in Python. To reach Claude, both launch a cURL command from their programs and pick the answer out of the raw output by hand.

Claude Platform's client SDKs are meant for this job. They are client libraries for calling the Claude API from a program's own language, and they come with reference documentation. Python, TypeScript and C# are covered, along with further languages: Java, PHP, Ruby and Rust programs can use an Anthropic SDK as well. The estimator's developer takes the TypeScript library, the analyst takes the Python one, and each looks up usage in the Client SDKs reference.

Credentials need no custom handling. The SDK reads `ANTHROPIC_API_KEY` automatically, and when that variable is not set, it uses the credentials from a CLI sign-in made with `ant auth login`.